Self-hosted sandboxes in Claude Managed Agents (beta) do not yet support `environment_variable` vault credentials, the type that shows a placeholder in the sandbox and substitutes the real secret at egress. The alternative is to register a custom tool, meaning a tool that your application executes. Your orchestrator already holds the credential, so it performs the authenticated call. The same approach serves any other case where vault credentials don't fit.